Create Plugin (`POST /v1/organizations/plugins`), in the Claude Plugins API for Claude Enterprise organizations, takes four values from the uploaded manifest, `.claude-plugin/plugin.json`: the Plugin's `name`, `display_name`, `description` and `manifest_version`. The `name` follows strict rules. It may be up to 64 characters long and may use lowercase letters from any alphabet, digits, and hyphens. Uppercase letters, spaces, underscores, and other punctuation are rejected.